**Q: Planning our backlog here. Do I need a ticket for writing handlers for web search, web fetch and code execution in our Claude API agent?**

No ticket is needed for those three. Code execution, web search and web fetch are server-side tools, which means that they run entirely on Anthropic infrastructure. Your part is to declare them in `tools`, and Claude handles the rest. Your application never has to run the search, retrieve the URL or host the sandbox.

Save the engineering time for client-side tools such as bash, text editor and memory. Anthropic defines those too, but your harness (the code that handles Claude's tool calls) has to execute them.